**The everything server spec sketched in SEP-1730**

SEP-1730, the Model Context Protocol (MCP) SDK tiering proposal created 2025-10-29, asked SDK maintainers to implement an everything server, the example server used for simplified conformance tests, based on a spec. Its sketch of the spec named four tools. `say_hello` returns simple text. `show_image` returns an image. `tool_with_logging` returns structured output and logs three events: start, process, end. `tool_with_notifications` returns structured output and has two notifications. The structured output format and the notification details were left as placeholders in the sketch.